**Every morning I stare at a pile of companies that hit our site and don't know where to begin. Can the Leadfeeder plugin sort them for me?**

It can, through the `daily-visitor-brief` skill, displayed as Daily Visitor Brief. This skill in the Leadfeeder plugin for Claude builds a prioritised daily brief of the companies that visited your website, drawn from Leadfeeder. The ranking uses two criteria: ICP fit, meaning how well a company matches your ideal customer, and engagement signal. The skill is intended for requests such as "what should I work on today", so a question in that form is enough for Claude to select it. Its purpose is to surface the high-intent accounts on your site.